Silas Alberti, SVP of Research at Cognition, the maker of Devin, made a prediction about agents in a claude.com article dated July 10, 2026. In a year or two, he said, 90% of agent sessions will be proactive ones that find a problem, scan the codebase and message the engineer with the fix. He expected agents of this kind to become the default for engineering teams.